The `--patent` mode of the `/claim-chart` skill, in Anthropic's litigation-legal plugin, produces a patent claim chart. It has three sub-modes: `--infringement`, `--invalidity` and `--review`. A patent number and at least one asserted claim are required. The skill then tells Claude to parse the asserted claims into elements, flag disputed terms for construction, and apply any Markman order, that is, any court ruling on how the claim terms are construed.